**What is the nav-tieout skill, and where does it live?**

It is a skill in the statement-auditor agent plugin, part of Anthropic's GitHub repository anthropics/financial-services. The file is `plugins/agent-plugins/statement-auditor/skills/nav-tieout/SKILL.md`. Its job is to tie a limited partner's (LP's) statement to the fund's NAV pack, the period's set of net asset value (NAV) figures. To do that, it has Claude recompute the LP's capital account from the NAV components and flag any line on the statement that doesn't agree. The skill's description also fixes the timing: "Use before LP statements are distributed." The repository's README adds that its agents draft work product for review by a qualified professional, and that every output is staged for human sign-off.